The Solo path is the branch of `/cold-start-interview` for users whose role is `solo`, in the litigation-legal plugin of Anthropic's claude-for-legal repository. Those users run it and then also run the Firm-associate path that follows, while `in-house` and `firm-associate` users skip it entirely. The skill frames solo practice around caseload, client expectations, retainer or contingency economics and office management. It treats in-house concepts as not applying: ASC 450 reserves, board memos, outside-counsel oversight and settlement-authority ladders up to a general counsel (GC).